# Campaign shapes compared: drafting and judging

The marketing-campaigns skill in anthropics/commerce-agents, part of the repository's merchant agent, requires each campaign draft to carry exactly one audience intent and one measurable that the campaign is meant to move. Claude passes these to the `stage_campaign` tool as the audience and the objective. A campaign's shape is defined by those two fields alone.

| Shape | Audience | Objective |
|---|---|---|
| Acquisition push | People who have not bought before | First orders in the window |
| Win-back | People inactive for a set period | Their activity a month later |
| Pre-arrival or last-call send | People with a date coming up | The add-on or sell-through it should move |

Audience and placement are phrased as intent. Because the targeting settings live in the host's system, the skill tells Claude not to describe them as set.

Reviews also differ by shape. An acquisition campaign's return is attributed revenue against spend, and attributed revenue is reported as what the channel claims to have driven, with that caveat stated wherever it would alter the conclusion. A retention send is read by comparing the audience's later behavior with its usual rate. Without such a baseline in the numbers, Claude is instructed to say that the effect of the send cannot be told apart from what those people would have done anyway.

The two kinds are not ranked on a single number. They appear side by side, each with the measurable it is judged on, and the figures are shown through `present_metrics`. A review covers the campaigns that `get_campaign_performance` returned; any other send is reported as not visible to this flow.